Giving up HIPAA readiness for an organization is the result of one specific record: the one Anthropic keeps to show that the organization processes no protected health information (PHI). On Claude Models on Google Cloud (Anthropic managed), this record is one of two things required before access is granted, the other being accepted terms. The feature that carries both preconditions is Enterprise Frontier Safeguards, currently in beta.